**The canary case**

A canary, in the `/claude-api hillclimb` loop, is a single eval case run before an unattended or expensive pass on a Claude-powered app. Its error and latency profile is compared with the baseline's. If the profile is degraded, the pass is held so that the round is not burned. The canary is one of three gates before a full pass, each costing at most one case against a pass that costs all of them.